# Attributing Claude spans to a workspace or organization

If several workspaces send Claude traffic to the same tracing backend, you can tell where a piece of work ran from the span itself. OpenTelemetry spans emitted by the Anthropic SDK or the Claude API can carry the ID of the workspace running the work as the string attribute `anthropic.workspace.id`. For the organization, the matching string attribute is `anthropic.organization.id`.